**Role-level model and effort limits in Claude Enterprise**

Role-level limits in Claude Enterprise narrow what the organization-wide settings allow, and they apply only to Custom roles. A custom role can be given a subset of models, after which its members see only those in the model picker. Haiku models are the exception and always remain available. The role can also cap the highest effort level that its members may pick on each model, effort being how much work the model puts into a response. A role can't exceed the organization's effort cap for a model.